**One click, many possible outcomes**

A single button press might load another page, reveal a menu or change something else entirely. Claude cannot tell these cases apart from the click alone. Two questions stay unanswered until it sees the screen: did the action work, and what does the environment look like now? Computer use answers both by giving Claude a screenshot after each action it performs, which is why that screenshot is necessary.